**Tool reference: the Otto Travel plugin for Claude**

The Claude marketplace listing for Otto Travel, a business travel plugin, names 17 tools. A tool here is a named operation that the plugin provides. The table sorts the names by subject.

| Subject | Tools | Count |
|---|---|---|
| Flights | `search_flights`, `query_flights`, `book_flight` | 3 |
| Hotels | `search_hotels`, `get_hotel_rooms`, `book_hotel` | 3 |
| Rental cars | `search_cars`, `book_car` | 2 |
| Preferences | `read_preferences`, `write_preference` | 2 |
| Loyalty programs | `read_loyalty_programs`, `write_loyalty_program` | 2 |
| Other | `get_bookings`, `get_booking_detail`, `cancel_booking`, `task_status`, `read_skill` | 5 |

**Comparing the booking groups.** Flights, hotels and rental cars each have one tool whose name begins with `search_` and one whose name begins with `book_`. Flights add `query_flights` and hotels add `get_hotel_rooms`, while rental cars have only the search and book pair.

**Comparing the stored-information groups.** Preferences and loyalty programs follow a shared naming pattern: a plural `read_` tool and a singular `write_` tool. Each pair lines up with a feature that the listing describes. For preferences, a user tells Otto their seat, cabin, airline or hotel brand one time, and Otto saves that for future searches. For loyalty programs, the listing says that loyalty numbers are added automatically to every reservation.

**The remaining five.** Three of them have names that refer to bookings without naming a type of travel: `get_bookings`, `get_booking_detail` and `cancel_booking`. The last two, `task_status` and `read_skill`, complete the total of 17.